The canonical case for the Model Context Protocol (MCP) Tasks extension, as named in SEP-2663 (created 2026-04-27), is protocol version `2026-06-30` with a client that declares `io.modelcontextprotocol/tasks`. In this combination the full task lifecycle of the extension applies. A server may respond to `tools/call` with an asynchronous task handle, deciding per request whether to do so, and the methods `tasks/get`, `tasks/update` and `tasks/cancel` operate on the task.